A video captioning service wants a calendar entry whenever a message from Anthropic carries a due time, and its developer needs to know which field holds it. The message is a Safety Notice from the Safety Cases API, a beta part of the Compliance API on Claude Platform. An example, with `message` shortened:

```json
{
  "type": "compliance_review_notice",
  "id": "rvn_01Jt5Yw2MnQx8VbK4zRcHd6F",
  "organization_id": "abcdef01-2345-6789-abcd-ef0123456789",
  "case_ids": ["rvc_01Hq3Zt8KpWv5NcR2yLbXs7D"],
  "kind": { "type": "response_requested" },
  "created_at": "2026-11-27T18:00:00Z",
  "message": "Anthropic has found no valid response to the Case in case_ids.",
  "respond_by": "2026-11-30T18:42:07Z"
}
```

The deadline is `respond_by`, which is `null` when there is none, so the code creates an entry only for a set value. `case_ids` links the notice to Safety Cases, and `message` holds Anthropic's text. If the service reads a Safety Notice file instead, it finds the same fields, except that `type` and `organization_id` are absent and `schema_version` is added.